A product designer at an online cooking school wants friendly messages in place of raw numbers when someone can't get into a live class on the site. She needs to know what each failure means and what the person should do next.

The Zoom plugin for Claude, in Anthropic's knowledge-work-plugins repository, gives these meeting errors in its reference for the Zoom Meeting SDK for Web:

- `3001` ERROR_NOT_EXIST, and its alternate `3610` MEETING_NOT_EXIST_ALT: the meeting does not exist, so verify the meeting number.
- `3003` ERROR_NOT_HOST: the user is not the meeting host, so use the host's ZAK token (a Zoom user token) to start.
- `3005` ANOTHER_MEETING_RUNNING: leave the current meeting first.
- `3008` MEETING_NOT_START: wait for the host or use "join before host".
- `3009` BE_REMOVED: the user was removed, cannot rejoin and must contact the host.

Her message for `3009` should therefore point to the host.